Messages API only: that is the extent of listed support for Anthropic SDK OpenTelemetry spans on four of the platforms that serve Claude. Every model is covered for Messages API calls there, but Managed Agents has no entry. A developer planning client-side tracing meets this narrower listing on Microsoft Foundry, on the Google managed form of Claude Models on Google Cloud, and on both Amazon Bedrock and Amazon Bedrock (bedrock-runtime).